`whatsapp-flows-design` is a skill included in WhatsApp Business Skills, the plugin by Automations.app that is listed in the Claude marketplace. It designs WhatsApp Flows. The plugin's listing names three uses that these designs serve: appointments, lead qualification, and structured customer intake.